**In a list of Bedrock memory stores, how can I tell which ones I created without filtering out the rest?**

Check the `created_by_me` boolean on each item. In the response of the Claude API's beta List Memory Stores (Amazon Bedrock) endpoint, `GET /anthropic/v1/memory_stores`, this field is true when the caller that made the list request created that memory store, and false otherwise. The value is relative to whoever is asking, so one store can show true for its creator and false for a different caller.

A query parameter shares the name `created_by_me` but does a different job: when true, it returns only the stores that the caller created. Leave it at its default of false and read the response field.